Where does a `skills/` or `agents/` folder belong in a Claude Cowork plugin? It belongs at the plugin's root, beside `.claude-plugin/` and never within it, and it should exist only if the plugin uses that kind of component. Whatever components are present, the manifest `.claude-plugin/plugin.json` cannot be left out, and folders and files are named in kebab-case (lowercase words joined by hyphens). These are the directory rules of Anthropic's create-cowork-plugin skill.